When a Claude Managed Agents agent opens a directory in its sandbox, reads notes kept from earlier sessions and edits them with its ordinary file tools, it is working with an attached memory store. This beta resource holds text documents optimized for Claude and is scoped to the workspace. The directory appears because the store was attached to the session. Amazon Bedrock provides service-run memory tools in place of the directory, and a self-hosted sandbox holds a downloaded copy that is kept in sync.